**I sent the browser toolset and nothing opened. Is a server supposed to start?**

*First week with the Claude API. I assumed that adding the browser tool would spin up a browser somewhere and hand me the finished result.*

No browser gets started for you. Browser use is a client-side tool, meaning your own application runs the browser. Claude decides on an action, such as `navigate` or `left_click`, and sends it as a `tool_use` block. Your code carries out that action in the browser it controls and returns the outcome as a `tool_result`. Until you write that executing layer, Claude's requests go unperformed. Python and TypeScript developers can begin with the SDK's browser toolset class (beta) instead of handling each call by hand.